Putting `--show-secrets` ahead of the system name breaks a single-system assessment, because whatever token comes first is read as the system to assess. The correct order is the name and then the flag:

```
<system> --show-secrets
```

This rule comes from the way the `modernize-assess` command in the code-modernization plugin for Claude Code picks its mode. A leading `--portfolio` selects Portfolio mode for the directory that follows it, and any other first token selects Single-system mode.